# Design note: cards, keys and reading size in Claude Desktop v6.6395.0

Claude Desktop shows a card when Claude needs a person's approval. Version v6.6395.0 (2026-11-17) changed how the keyboard interacts with several of these cards, added one prompt and removed one display setting.

**Approval shortcuts.** Where keyboard focus sits decides how many presses an approval takes. With focus outside the approval card, the shortcut needs two presses. The first one only moves focus to the button. Pressing the same key again after a moment confirms.

**Deleting a scheduled task in Cowork.** The card on which Claude asks to delete a scheduled task gained a warning that sessions the task started may be removed too. Enter stopped working for Delete, which now needs a click.

**Website permission in Cowork.** The button order changed so that Deny comes first and the main Allow button comes last. Someone who presses Tab reaches Deny before any other button.

In each of these three cases, a single habitual keystroke does less than before: a shortcut pressed from outside the card doesn't approve at once, Enter doesn't delete, and the first Tab stop is a refusal.

**A new folder prompt in Cowork.** On macOS, renaming or moving a folder that is connected to a cloud session brings up a prompt to keep it connected, so the person doesn't have to connect it again.

**Reading size.** The Transcript text size setting was removed. Transcripts read at one size, and zoom makes them larger.